**Comparing the two List operations for roles in the Claude Compliance API**

Two endpoints in the Roles reference of the Claude Compliance API have names that start with "List Compliance Role", and they answer different questions.

**What each one lists.** List Compliance Roles returns the roles of an organization. List Compliance Role Permissions works one level down and returns the permissions of one given role in an organization.

**What each one needs.** Listing roles takes a single path parameter, `org_uuid`, the identifier of the organization. Listing permissions takes two, because the request has to name both the organization (`org_uuid`) and the role (`role_id`).

**How the paths differ.** Both are GET requests, and the second path is the first with `/{role_id}/permissions` added to the end:

```
GET /v1/compliance/organizations/{org_uuid}/roles
GET /v1/compliance/organizations/{org_uuid}/roles/{role_id}/permissions
```

**What they share.** Each path opens with `/v1/compliance/organizations/{org_uuid}/roles`, so each is scoped to one organization per request.

A similar pairing appears among the response objects that the Roles reference defines. There are two of them, `RoleListResponse` and `RoleRetrieveResponse`, shown under the headings Role List Response and Role Retrieve Response. Their descriptions are identical: "Role information for compliance responses." The description therefore does not tell the two apart, and a developer reading the reference has to go by the object name, in which the word `List` or `Retrieve` is the only part that changes.